One listing isn't enough for a Model Context Protocol (MCP) server that self-hosted Claude Managed Agents should reach by name at a private address. First confirm that you control the name's DNS records; anyone else who does could aim the server at different private addresses inside your network. Then write the name, for instance `mcp.internal.example.com`, twice in the settings file and apply the change. It goes once in `mcp.allowed_hostnames` and once, with no port, in `mcp.private_hostnames`.